**Q: Our Claude Code plugin marketplace lives inside a huge monorepo. Any way to avoid checking out everything?**

Use `--sparse <paths...>` when you run `claude plugin marketplace add`. The flag exists for monorepos: it restricts the git checkout to the directories you list, and it accepts more than one path.

```bash
claude plugin marketplace add <source> --sparse <paths...>
```

It applies only to `github` and `git` sources, meaning marketplaces Claude Code clones, such as `owner/repo`, an SSH address, or a URL ending in `.git`. A marketplace fetched as a hosted `marketplace.json` or read from a local path can't use it. The command also refuses `--sparse` when you pass `--claudeai` to add a marketplace hosted on claude.ai.